**Q: In `rbac_groups` mode, people who aren't in any of the listed groups just fall back to the org-wide Claude Code managed settings, right?**

That isn't how it works. After Claude Code managed settings are switched to `rbac_groups` mode, a member who is in no listed RBAC (role-based access control) Group receives the default settings. If no default is set, that member receives no settings at all. The organization settings are not the fallback in either case.

One situation can look like a fallback: if you switch while there are no group settings and no default, the organization settings are copied into a new default, but that copy doesn't follow later changes to them. The switch is made with `POST /v1/organizations/claude_code/managed_settings/configuration`, in the beta Claude Code Managed Settings API for Claude Enterprise organizations only.